**What ID do I get back from the `default` or `slack_default` level in `anthropic_beta_claude_tag_slack_channels`? I can't find a field for it.**

There is no such field. In this data source of the Anthropic Terraform provider, `items.sources.model` and `items.sources.reply_mode` report which settings level a Slack channel's value comes from, and the nested schemas for their `default` and `slack_default` levels list no attributes at all. The other four levels do carry identifiers. `slack_channel` and `slack_parent_channel` each have a `slack_channel_id` starting with `slch_`, and `slack_workspace` has a `slack_workspace_id` starting with `slws_`. `slack_grid_channel` has a `slack` object with Slack's own `channel_id` and `workspace_id`. All of these attributes are read-only.